**What's an "actor" in the Usage and Cost Analytics API? Is it another word for user?**

It's broader. An actor is the identity that made a request, and users are only one kind. In the Usage and Cost Analytics API (beta), `group_by[]=actor` by itself returns user rows, rows for non-user identities, and an `actor: null` row that holds usage attributed to no one.

To get one row per user, as the legacy Claude Enterprise `user_usage_report` and `user_cost_report` endpoints return, pair the grouping with a filter:

```
group_by[]=actor&actor_types[]=user_actor
```

The filter removes the non-user rows and the `actor: null` row, so the remaining rows can add up to less than the unfiltered total.